An e-commerce business, marketplace, or platform that needs to reach shipping carriers around the world through one API can do so with Shippo. The software is described as multi-carrier because that single API covers USPS, UPS, FedEx, DHL, and 40+ additional carriers. This description comes from the Claude marketplace page for the Shippo connector, the integration that makes Shippo's shipping functions available in Claude.